`read:org_audit` offers read access to Safety Cases and Safety Notices on Claude Platform under three limits. The beta Safety Cases API must be available, the key's organization must have a parent organization, and the key reads only the records of its own organization. An organization with no parent gets no such access from this scope.